**One keypress from Manual mode**

Suppose a Claude Code terminal session is in Manual mode, asking before most file edits, and you want those prompts to stop. Press `Shift+Tab` a single time and the session moves into `acceptEdits` mode, where edits inside the working directory are auto-approved. If you know before launch that you want this behavior, skip the keypress and start the session with `claude --permission-mode acceptEdits`, which opens it directly in that permission mode.